A coordinator on a self-hosted Claude Managed Agents server is an agent that lists other agents as subagents, and pausing one of those subagents affects it twice over. First, any coordinator session in which the paused agent is running a command has its sandbox ended, and unpausing won't recover that sandbox's processes, logs or files outside a `/workspace` volume. Second, while the pause lasts, a request to create a new session of that coordinator gets a `400` error with `error.details.error_code` equal to `agent_paused`.